`ttlMs`, the cache lifetime hint in a Model Context Protocol (MCP) `ListToolsResult` (schema 2026-07-28), is read differently depending on its value. At `0`, the `tools/list` response SHOULD be considered immediately stale, and the client MAY re-fetch it every time the result is needed. With a positive number, the client SHOULD regard the result as fresh for that many milliseconds, counted from when the response was received.